Skills in Claude Managed Agents come in two kinds. The prebuilt ones are `xlsx`, `docx`, `pptx` and `pdf`, and each suits a job that produces that type of artifact. Custom skills are referenced by `skill_id`. The limit is 500 skills per session, and that number counts prebuilt and custom skills together rather than giving each kind its own allowance.